The `email` claim in a refreshed ID token, when signing in with Claude (in beta), holds the address that is on the person's Claude account at the time of the refresh. It is present if the refresh's scopes include `email`. The companion claim `email_verified` is never part of an ID token from a refresh, and its absence carries no information: the address might be verified or might not be. The refreshed token alone can't settle that question for your app.